**Design note: keeping a Claude-drafted protocol traceable**

**Purpose.** Claude can help a clinical development team draft a clinical trial protocol, flag risky endpoints (the outcomes that a trial measures) and trace findings to their sources. This note explains how the workflow keeps the draft checkable, which matters because the draft is not medical, legal or regulatory advice and has to pass through expert review.

**Two layers of input.** The company's documents and the drug's prior clinical data account for most of what a protocol says, so the attached files are what Claude drafts from. Similar trials and FDA guidance form a second layer and serve as references. Reviewers need a way to verify that second layer, and the prompts are written to provide one.

**Similar trials are cited by NCT number.** When the team asks Claude to compare its eligibility criteria with those of the similar trials that Claude found, the request also asks it to show where the team's criteria are stricter and to cite the NCT number of each trial. That number is the trial's identifier on ClinicalTrials.gov, which Claude searches through the Clinical Trials connector.

**FDA guidance is linked and quoted.** The team asks Claude for both a link and a quotation, so a reviewer can open the original and compare the wording.

**Known limit.** Citations show what Claude used, and they can't reveal what it overlooked. Claude may miss relevant FDA documents, so the team also searches the FDA's guidance independently.